In an Agent Skill's `SKILL.md`, `description` is the frontmatter field that explains the Skill, and it is mandatory alongside `name`. Three hard limits apply to it: the value must be non-empty, it has a ceiling of 1,024 characters, and XML tags are not allowed inside it. Beyond those limits, the YAML field has a content goal in two parts. It should say what the Skill does, and it should say when the Skill is to be used.